A cost accountant at a valve manufacturer wants to see what a finished job really cost and which customer order it was built for. Both sit on the `production_work_orders` tab of the claude-for-manufacturing plugin's consolidated dataset, the workbook that `data-consolidate` emits. Each row carries part, qty ordered, due date and status. Since contract version 5 it also carries the sales order as `sales_order` / `sales_order_verbatim`, which stay null where the source holds no link. Version 6 added closed-job cost, present where the ERP holds it: `actual_material_cost`, `actual_labor_cost`, `actual_burden_cost` and `actual_subcontract_cost`, each with a `currency`, plus `qty_completed`, `closed_date` and `revision`. All of these version 6 fields are nullable, so he should expect empty values for jobs whose costs his ERP does not keep.